**On Bedrock InvokeModel I put betas in the body. Porting `thinking.block_binding` to Vertex AI, do I do the same?**

No, Vertex AI takes it as an HTTP header:

```
anthropic-beta: thinking-binding-controls-2026-08-01
```

Claude's thinking block-binding controls consist of `thinking.block_binding` and `input_transformations`, and they're in beta. The beta name stays identical on the Claude API, Claude Platform on AWS, Amazon Bedrock and Vertex AI, so only the placement changes in your port. Bedrock itself has two placements: InvokeModel reads the `anthropic_beta` body field, and Claude in Amazon Bedrock reads the `anthropic-beta` header.

Microsoft Foundry support is unconfirmed, meaning it hasn't been verified either way. Wherever the header is rejected, use strip-and-retry.